`thread_not_found`, `thread_already_continued` and `thread_continue_in_flight` are the error codes that trigger a replay in hand-written message thread code (beta, Messages API). When a continue request fails with one, the code resends its full history plus the new messages with `thread={"type": "create"}`. A repeated `thread_not_found` right after a replay, or `thread_unsupported_request`, ends threading instead. Other codes are re-raised.

```python
# code is error.details.error_code; replayed means the last reply came from a replay
if code == "thread_unsupported_request" or (code == "thread_not_found" and replayed):
    threaded = False
elif code not in ("thread_not_found", "thread_already_continued", "thread_continue_in_flight"):
    raise
```